**Q: Helpdesk here. An employee still sees the old Claude with chat and Cowork split, although we enabled the new version for the org. Do they need to reinstall something?**

There is nothing to install for unified Claude, the Claude Enterprise experience that combines chat and Cowork. Ask the employee to refresh the Claude app first. If the new experience still doesn't appear, check the **Chat and Cowork unified** setting in two places: it must be on for the organization, under Organization settings > Capabilities, and on for that employee's role. Since you've already enabled it for the organization, look at the role next. In a staged rollout, people outside the pilot are placed in a custom role that leaves it out.